A support agent at an online sheet-music library gets a ticket: "I joined using my Claude account and now I can't get in. What's my password?" The agent searches the customer record and finds that none was ever set.

This is expected with Sign in with Claude, the beta feature that lets people sign up for and sign in to an app with their Claude account. People who sign up this way don't have a password with the app. The developer should therefore give them a way to recover their account, and the design of that route is part of planning the integration. It is best built in advance, because developers also shouldn't rely on Anthropic to notify them when someone unlinks the app or deletes their Claude account.